"Cannot find symbol," says the compiler when a developer on a chess coaching site types a guessed constant for a Claude model that came out after the project's SDK version. The next dependency upgrade window is a month away.

No upgrade is needed to try the model. In the Anthropic Java SDK, `Model` (in `com.anthropic.models.messages`) is an open class whose `of(String)` factory takes any string, and the params builder has a `String` overload that calls the factory itself. With `some-new-model` standing in for the real name:

```java
Model model = Model.of("some-new-model");

MessageCreateParams params = MessageCreateParams.builder()
    .model("some-new-model") // equivalent to .model(Model.of("some-new-model"))
    .maxTokens(1024L)
    .addUserMessage("Hello, Claude")
    .build();
```

Either form produces the same request. Both mainly serve to bridge the wait for an SDK release that includes the value, after which the typed constant should replace the string.